**Decision guide: routing an owner's request in growth-pulse**

Anthropic's growth-pulse skill, in the Small Business plugin, builds a full "pulse" from five views of growth: channel trend, funnel conversion, campaign return, product performance and customer sentiment. Not every request calls for all five, and some lead to another skill.

**Is the question narrow?** The skill tells Claude to give the slice that was asked for and not to force the full pulse on it.

| The owner asks | The slice contains |
|---|---|
| "How did the campaign do" | Campaign return, plus the sentiment check |
| "How's the pipeline" | Funnel conversion and stalled deals |
| "What's selling" | Product performance |
| "Are we getting reviews" | Sentiment |
| "Where should I spend next month" | Channel trend and campaign return, with the three actions weighted toward budget |

**Does the owner want a tool that is not connected or listed?** The connectors named in the skill are the tested paths, not a limit. Claude is to offer `build-connector`, which looks in the connector directory first and otherwise connects through Zapier. It never hand-builds against a raw API. The new tool then works like any other optional connector, under the same approval gates.

**What should be offered at the end?** A one-line finding comes first, and the next-step offers depend on what the pulse showed. Actions about content or promotion point to `content-strategy`, reached by saying "what should I promote." A funnel problem points to `/grow-pipeline`, reached by "fill my funnel." The finance side belongs to `business-pulse`, reached by "how's the business doing." Claude makes no more than three offers and drops any that the owner has already declined in that session.